Marketing teams want to call their product the best, while legal teams need each claim to be true or, at minimum, not provably false. Two consequences mark the claims that matter most: a competitor's demand letter and a regulator's inquiry. Spotting such claims, and proposing fixes that remove the legal exposure without draining the copy's energy, is the stated goal of `marketing-claims-review`, a skill in the product-legal plugin that Anthropic publishes in its claude-for-legal GitHub repository.